`mcp_toolset` entries in a session's effective `tools` block the clearing of `mcp_servers` in Claude Managed Agents (beta). As long as one of them references a server belonging to the agent, an `agent_with_overrides` object that sets `mcp_servers` to `null` or `[]` is rejected with a 400 error. The fix fits in the same create request: add a `tools` override that leaves those entries out. Since overrides replace rather than merge, that `tools` list must contain every tool the session should retain.